On earning customer trust, "Building AI agents for financial services," an Anthropic article dated October 30, 2025, says that transparency matters. It gives financial organizations three pieces of advice. They should make it clear when a customer is interacting with an AI agent versus a human, explain what the agent can and cannot do, and provide straightforward pathways to human specialists when needed.